# Roles in MCP Authorization

The Model Context Protocol (MCP) handles authorization at the transport level. The mechanism lets an MCP client send requests to a restricted MCP server on behalf of a resource owner, the party for whom the client acts. Version 2026-07-28 of the MCP authorization specification defines this flow for HTTP-based transports. No MCP implementation is obliged to support authorization, because the specification marks it OPTIONAL. An implementation that does support it over an HTTP-based transport SHOULD conform to the specification.

Three roles take part, and the first two map directly onto OAuth 2.1.

**The MCP server.** A protected MCP server plays the part of an OAuth 2.1 resource server. It accepts protected resource requests that use access tokens and responds to them.

**The MCP client.** The client is an OAuth 2.1 client. It makes the protected resource requests, and it does so for a resource owner.

**The authorization server.** This party interacts with the user when that is necessary, and it issues the access tokens that are used at the MCP server. It may be hosted together with the resource server, or it may be a separate entity. How it is implemented lies outside the scope of the MCP specification.

The division matters when you ask where a token comes from. Issuing is the job of the authorization server role, and accepting is the job of the MCP server role. The two roles stay distinct even in a deployment that hosts them together. A team that builds a protected MCP server over HTTP is therefore building a resource server, and it decides separately where the authorization server lives.